**Which setting shrinks stored MCP tool output on self-hosted Managed Agents?**

Lower `mcp.max_result_bytes`, which is one of the MCP server settings for a self-hosted Claude Managed Agents server. MCP stands for Model Context Protocol, and MCP servers supply the tools that agents use to work in other systems, such as an issue tracker. The server stores up to 8 MiB of a tool's result, and a smaller `mcp.max_result_bytes` value makes it store less than that maximum.

Two related behaviors are worth knowing. Long results are shortened, so the model might read only part of what the server stores. Responses over 8 MiB are refused altogether, and the model then reads an error instead of the tool's result.